**Q: If a destination's `workspaces.type` is `all`, I assume it shows up for any ID I put in `workspace_ids`, even a mistyped one. Is that how `anthropic_telemetry_destinations` filters?**

No. In the Anthropic Terraform provider, an ID that isn't the ID of one of your organization's workspaces matches no destination, and that includes destinations whose type is `all`.

For a real workspace ID, a destination covers the workspace in any of three cases: its `workspaces.type` is `all`, its `include` list has the workspace, or its `exclude` list doesn't have it. The destination's state plays no part in the filter, so enabled and disabled destinations can both match.